**Some of my eval inputs are local files and some are hosted on the web. Can a hillclimb report point at both, and how little can I get away with writing?**

One string per artifact is enough. In the hillclimb state schema (v2), an `Attachment` has a single non-optional field, `ref`, which accepts three forms: a path relative to the flow root, a `data:` URI, or a URL.

```json
[
  { "ref": "inputs/floorplan.svg" },
  { "ref": "data:text/plain,hello" },
  { "kind": "url", "ref": "https://example.com/spec", "alt": "Product spec" }
]
```

The first two entries omit `kind`, which is fine because it is inferred from `ref` when missing. The third sets it explicitly and adds the optional `alt` string. Write local paths relative to the flow root.